**The local Microsoft 365 connector behind a pinned PAC script**

The local Microsoft 365 connector in Claude Desktop on 3P can fail when a PAC (proxy auto-configuration) script pinned with `egressProxyPacUrl` sends one of its hosts to a proxy that blocks the host or requires a sign-in. Users then can't sign in to the connector, or Claude can't read some files. Allow the host at the proxy without a sign-in. If your firewall allows direct connections to Microsoft, you can instead have the script return `DIRECT` for that host and for the Microsoft Graph host, then restart Claude Desktop.